# Three responses, one request: case readings for Claude Fable 5.2 fallbacks

Suppose a Claude Messages API request names `claude-fable-5-2` and lists `claude-opus-4-8` in the beta `fallbacks` parameter, so that a declined request is re-run on Opus 4.8 within the same call. The cases below show how to interpret different results.

**Case 1: a visible handoff.** The `content` array holds a block of type `fallback`, and `stop_reason` is not `"refusal"`. This filter prints the handoff:

```bash
echo "$response" | jq -r '.content[] | select(.type == "fallback") | "\(.from.model) declined; \(.to.model) continued"'
```

One block appears for each model that ran and declined in this turn. Running `jq -r '.model'` reports the model that produced the message, here the fallback and not Fable 5.2. The rescue is charged at the Opus 4.8 rates. If the Fable 5.2 decline came mid-stream, it is billed at normal rates.

**Case 2: no handoff printed, yet the fallback answered.** The filter outputs nothing, but `usage.iterations` includes an entry of type `fallback_message` and the turn was not refused. This pattern fits a sticky turn, a product of sticky routing. Such turns carry no `fallback` block, which is why `fallback_message` is the dependable served-by signal:

```bash
echo "$response" | jq -e '[.usage.iterations[]? | select(.type == "fallback_message")] | length > 0'
```

**Case 3: the signal is present, but `stop_reason` is `"refusal"`.** Nothing was rescued. A fallback model can decline too, and a refusal on the final response means that every model in the chain refused. Counting this turn as served would be wrong, so the `fallback_message` test must always be combined with a check of `stop_reason`.